**Finding out which models the Claude API offers**

An application that needs to know which models are available for use in the Claude API, for instance to fill a model picker, can ask the API directly. The reply puts newer releases ahead of older ones, so the most recently released models sit at the top of the `data` array. The call that returns this list is the beta List Models endpoint, reached with a GET request to `/v1/models`.